What Claude can see through the connector is limited by the user's role: "Claude only accesses data permitted by your Pliant role." Changes also need the user's approval before they go through. Both claims come from the security statement in the Claude marketplace listing for Pliant, a corporate card and spend management platform.